A production scheduler is handed a bid promising delivery in "8 weeks." He needs to plan a build around it but cannot tell when the clock starts, or whether the figure covers the first sample part or the full run.

The supplier-quote-request skill of the Claude for Manufacturing plugin treats this in its bid-comparability reference. It says the quote request should mandate lead time in two parts, first article and production, so the initial part and the regular run each get their own figure. It also says lead time should be stated from a named event, such as receipt of order or receipt of tooling approval, rather than as a bare number like "8 weeks."

With that requirement in the request, each supplier returns two lead times tied to an explicit starting point, which the scheduler can compare across bids without guessing.